**Q: I'm nervous about letting Claude for Manufacturing adapt one of our old models. Could it overwrite the original?**

The "open, apply, save as new" sequence, used by `design-space-explore` and by path B of `rfq-to-quote`, is written to prevent that. The open model is first copied to a new name, and the copy becomes the active document. This happens before any parameter change, and the active document's name is read back before the first write.

Parameter sets are then applied in the new document only. The prior model is never saved, never edited in place, and never the active document during a write.

One caveat applies: this sequence, described in `adapt-prior-model.md`, has not been run through the Fusion connector in the repository.